**A user types "somewhere warm in March with a beach, not too pricey" and our Claude-powered search returns hotels. Since they wrote that freely, are we promptable?**

Not if hotels or flights from your inventory are all they get back. Claude Platform treats typical travel search as a non-promptable offering, and the reason is limited output. End customers do describe a trip in their own words, as in your example, but the response is confined to the developer's inventory. Free wording on the input side doesn't decide the classification here; the limit on what comes back does. Small product decisions can change the answer, so revisit it if the search starts returning more than inventory results.